**Q: For a flag I plan to retire from a slash command, writing "deprecated" next to it is enough, right?**

Not by the pattern in the command-development skill of Anthropic's plugin-dev plugin. Its sample changelog comment for Claude Code slash commands gives three pieces of information: the version that deprecated the flag, the version that will remove it, and what to use instead. Known issues get similar detail, with an issue number plus either a workaround or a planned fix. The sample, written for an illustrative command, reads:

```markdown
DEPRECATION WARNINGS:
  - The --legacy-mode flag is deprecated as of v2.1.0
  - Will be removed in v3.0.0 (estimated 2025-06-01)
  - Use --modern-mode instead

KNOWN ISSUES:
  - #123: Slow performance with large files (workaround: use --stream flag)
  - #456: Special characters in Windows (fix planned for v2.2.0)
```